# Plan review: a pilot of Chat and Cowork unified

An admin at an eligible Claude Enterprise organization drafted a pilot of the unified Claude experience, which merges Chat and Cowork. Reviewer comments follow each line.

> *Turn it on in Capabilities, then narrow it to the pilot team.*

Reverse the order. An Owner or Primary Owner enabling it in Organization settings > Capabilities gives it to everyone on a built-in role. Move the other members first, to a custom role with it off in Organization settings > Roles. SCIM role sync can then add waves.

> *The pilot role limits mobile too.*

It doesn't yet. Mobile access can't be limited to selected roles; it can be blocked through the identity provider.

> *The sandbox can reach the internet from day one.*

Network egress is off by default for Enterprise. Choose among off, package managers only, a custom list of domains, and all domains.

> *Share chats is on, so testers can share results.*

Where Claude ran code or created files, Share cloud sessions must be on as well.

> *Efficient mode is all-or-nothing.*

It can target specific custom roles, or the whole organization from the Models page. It keeps unified Claude on Sonnet and Haiku models, starts new sessions on Claude Sonnet 5.5 at low effort, and doesn't affect other products. The model allowlist also applies.

> *Expand after three days.*

The recommended sequence is a review with IT, security, and procurement (Claude chat and Cowork in the cloud), then a pilot in a sandbox organization or one role after checking egress, connector, sharing, and Computer access settings, then expansion after two to four weeks of monitoring.